**Cloud session or SSH session for a task that must not stop**

A cloud session is the choice for a Claude Code task that must not stop. The alternative, an SSH session in Claude Desktop, runs Claude Code on your own remote machine. With a Claude account, it uses a sign-in that expires, and the task waits or stops when that happens. Desktop doesn't display how much time that sign-in has left, so you can't check the remaining time before you leave.